Get Project Tags is the beta Claude API endpoint that retrieves a project's tags. The project is identified by `{claude_project_id}` in the path, and the method is GET. It sits in the Apps section of the organization reference. Its path is shared with Update Project Tags, which uses POST to set or remove the project's tags.

```
GET /v1/organizations/apps/projects/{claude_project_id}/tags
```